The `tools` parameter of Update Agent (`POST /v1/agents/{agent_id}`, Claude Managed Agents beta) sets the tool configurations available to the agent. Its array accepts three kinds of entry: an agent toolset (`BetaManagedAgentsAgentToolset20260401Params`), an MCP toolset (`BetaManagedAgentsMCPToolsetParams`) and a custom tool (`BetaManagedAgentsCustomToolParams`). The array is a full replacement of the existing tools, with a maximum of 256 tools across all toolsets. An empty array or null clears it, and omitting it preserves it.